# Team convention: one helper adjusts a session cap, another clears it

Our services call Claude Managed Agents (beta, header `managed-agents-2026-04-01`) from several languages. A session budget caps list cost, which is consumption priced at public list rates. Two session updates touch it, and we keep them in separate functions because only one can be followed by another cap.

## Adjusting

The Python reference call is below. The amount is a string counting US cents, so `"500"` is $5.

```python
updated_session = client.beta.sessions.update(
    session.id,
    budget={
        "type": "limit",
        "max_list_cost": {"amount": "500", "currency": "USD"},
    },
)
print(updated_session.budget.max_list_cost.amount)  # 500
```

The helper may raise or lower the cap. Its one bound is that the value be strictly greater than the list cost consumed so far. Callers handle the 400 error `budget.max_list_cost must be greater than the session's consumed list cost`.

## Clearing

Sending `"budget": null` takes the cap away, resumes the work that the budget paused, and yields a `session.updated` event with `budget` set to `null`. A session cleared this way cannot receive a new budget. Reviewers flag these forms wherever they appear in a session update:

| Client | Form |
|---|---|
| Python | `budget=None` |
| TypeScript | `budget: null` |
| Ruby | `budget: nil` |
| Go | `Budget: param.NullStruct[anthropic.BetaManagedAgentsBudgetLimitParam]()` |
| Java | `.budget(Optional.empty())` |
| C# | `Budget = null` |
| PHP | `requestOptions: ['extraBodyParams' => ['budget' => null]]` |
| CLI | `--budget null` |
| Rust | `.budget(Nullable::Null)` |

In Python, `client.beta.sessions.update(session.id, budget=None)` is a removal, so the adjusting helper must refuse a `None` budget and not forward it. Code that needs more room while keeping a limit calls the adjusting helper.